The Claude Fable launch video looked a bit muted during editing, which Thariq Shihipar knew was the result of color grading, though he did not really know what color grading was. His first attempt was to have Claude produce a few variations to pick from. He then realized he did not know what "good" looked like in this area. As told in his July 6, 2026 field guide to Claude Fable 5, he instead asked Claude to teach him about color grading to discover his unknowns.